A program manager has a kickoff meeting tomorrow for a trial of Claude on the company's own cloud, and forty open questions. She needs to know which to settle first.

For a move from Claude Enterprise to Claude Desktop on 3P (a third-party provider), four decisions affect the pilot most:

1. Which provider to use: Amazon Bedrock, Google Cloud's Agent Platform, Microsoft Foundry, or the company's own LLM gateway.
2. How configuration reaches devices.
3. How users authenticate to the provider.
4. What users can import: open import, or `allowedOrganizationUuids` set to the organization's ID, which needs Claude Desktop 2.26454.0 or later.

For the first, the team weighs existing cloud agreements and identity setup, who processes conversation data, native web search, data residency options, and public sector needs.